**Q: If I plan to grade how students worked with an AI, should I tell them? A colleague says they'll only perform for the rubric and I should just announce that the final product counts.**

Tell them. Claude Academy's Teaching AI Fluency course calls this pedagogical transparency, and its lesson "Designing assignments for AI Fluency" lists it as one of three key principles, next to authenticity and iteration. The principle means being clear that the collaboration process is assessed, and not only the outputs. Announcing that just the final product counts would run against it. The lesson's reflection questions also ask you to think about how you will communicate the value of process and reflection to your students.